A home-made script at a pet-insurance quoting startup lists the container registry, picks an entry, and confirms that its signature is valid. The developer plans to use it for the software that connects claude.ai to an internal pricing MCP server.

For an MCP tunnel in Claude Enterprise, that approach has a gap: older signed releases also pass the signature check, so a valid signature doesn't show that the release is the intended one. The chart version and the three digests should come from the MCP tunnel releases page, not from the registry. The digests cover the Helm chart, `tunnel-gateway` (the proxy image), and `tunnel-client`, and each starts with `sha256:`. They replace the placeholders in the verification commands and in later steps.

If the signing identity changes, the same releases page gives the new value for cosign's `--certificate-identity-regexp` flag.